**Q: How does the research-desk workshop start an analyst's job so that the result gets graded, instead of just sending a prompt?**

It sends a `user.define_outcome` event as the kickoff. In Act 3 of this Claude Managed Agents workshop, found in Anthropic's cwc-workshops repository, you fill in the stub `TODO(workshop-6)` in `src/lib/sessions.ts`. The event carries three things: the task description, the rubric text and `max_iterations`. An outcome, in this sense, is a description of done plus a rubric that the platform grades against. According to the workshop, this kickoff replaces "send a message and hope" with "declare what done looks like and let the grader hold the line."